**`agent-memory-2026-07-22` replaces the Managed Agents header**

`agent-memory-2026-07-22` is the `anthropic-beta` value for the Claude API's memory store endpoints, `/v1/memory_stores` and its sub-resources. On those endpoints it replaces `managed-agents-2026-04-01`, the Claude Managed Agents beta. A request carrying both values gets a `400` error, since endpoint-specific beta headers aren't always combinable. A raw request uses this line:

```http
anthropic-beta: agent-memory-2026-07-22
```